**What do I need in place before I can start building with Zoom Realtime Media Streams?**

The RTMS quickstart in the Zoom plugin for Claude, a partner-built plugin in Anthropic's knowledge-work-plugins repository, lists four prerequisites for Zoom Realtime Media Streams (RTMS). You need Node.js 20.3.0 or later, with 24 LTS recommended. You need a configured webhook endpoint and a server that can handle WebSocket connections. Finally, you need the right kind of Zoom app for the product you are streaming from: a General App for meetings and webinars, a Video SDK App for Video SDK, or an approved Contact Center / RTMS integration for Zoom Contact Center Voice.